The scopes `read:plugins`, `read:org_audit` and `read:compliance_org_data` all reach further than organization-owned plugins on the Download Plugin Version Archive endpoint of Anthropic's Plugins API (Claude Enterprise only). A key with any one of them can download the files of plugins that members keep in their personal plugin marketplaces. That access includes files that claude.ai's admin settings do not show. For `read:compliance_org_data`, the Compliance API must be enabled for the key to be accepted.